Cloud platform APIs and the first-party Claude API each suit a different set of teams. Cloud platform APIs, available on AWS, Google Cloud, and Microsoft Azure, are best for existing cloud commitments, specific compliance requirements, and consolidated cloud billing. The first-party Claude API is best for new integrations, for full feature access, and for teams that want a direct relationship with Anthropic.